Anthropic's credential restrictions for Claude Code leave customers free to provision and manage their own API keys or third-party inference provider credentials. A customer can, for example, configure an API key in a development environment, a secrets manager, or a machine image for use by its own authorized users. Two provisos apply: the resulting usage is billed to the key owner under their agreement with Anthropic or the applicable provider, and it is not resold or intermediated.